Before letting his team adopt a plugin, a tech lead named Wei wants three answers: what it contains, whether it has been touched recently, and how much context it will consume. His habit was to install it and poke around.

The `/plugin` screens in Claude Code gained that information over three releases, so he can check before installing:

- Version 2.1.143 (May 15, 2026) added projected context cost to the marketplace browse pane, as token estimates per turn and per invocation.
- Version 2.1.144 (May 19, 2026) made the browse and discover panes show when a plugin was last updated.
- Version 2.1.145 (May 19, 2026) made the Discover and Browse screens show a plugin's commands, agents, skills, hooks and MCP/LSP servers ahead of installation.

On 2.1.145, Wei types `/plugin` and reviews all three. The token figures are estimates.